# How to install and manage an organization plugin in Claude Desktop (Claude for Government)

These steps are for Claude for Government users on Claude Desktop 19.9903.0 or later. Earlier versions use different labels for some screens. A plugin is a package of capabilities for Claude, such as skills and slash commands.

## Install a plugin

1. Select **Plugins** in the sidebar.
2. Check **Your plugins** first. It holds what you already have installed, and anything your administrators set to install automatically is installed without action from you.
3. Look at the list underneath, which contains the plugins your administrators have made available to you. A plugin offered for you to choose remains available there until you install it.
4. Select **Show all** beside either list to see all of its entries.
5. Open the plugin you want and click **Add**.

When a plugin you expected appears in neither list, the person to ask is your organization's owner.

## Inspect, switch off, or remove a plugin

1. Go to **Plugins** and open one of your installed plugins.
2. Review what it provides.
3. Turn it on or off, or remove it.

Removal lasts. Once you remove a plugin, it stays removed on the device you are using, and this applies equally to plugins that your administrators configured for automatic installation. Turning a plugin off is a separate control from removing it, and you can turn the plugin on again from the same place.